**Choosing a tracer provider and content mode in code (Anthropic Java SDK)**

To have one Anthropic Java client use a tracer provider of your choosing and the `CONTENT` content mode, build the OpenTelemetry options from the inside out. First rebuild the trace options with the content mode. Next place them, together with the provider, in the top-level options. Finally pass those to the client builder. The names involved are `OpenTelemetryContentMode.CONTENT`, `.traces(...)`, `.tracerProvider(...)` and `.openTelemetry(...)`.

```java
var envOptions = OpenTelemetryOptions.fromEnv();
var traces = envOptions.traces().toBuilder()
    .contentMode(OpenTelemetryContentMode.CONTENT)
    .build();
var options = envOptions.toBuilder()
    .tracerProvider(tracerProvider)
    .traces(traces)
    .build();
var client = AnthropicOkHttpClient.builder().fromEnv().openTelemetry(options).build();
```